**What `model_context_window_exceeded` saves a developer from computing**

`model_context_window_exceeded` appears in the `stop_reason` field of a Claude Messages API response that filled the model's context window. Because the API reports this ending, a request can set a large `max_tokens` without first working out how many tokens the input uses. Receiving this value means the output was as long as the window permitted for that input, and the response is treated as truncated. Requests that enable Resumable Messages (beta) follow that feature's steps for this stop reason.